**My request builder always adds `fallbacks`. Does that matter on a credit retry?**

*One helper builds all my Claude Messages API calls, so the retry after a refusal gets the same parameters plus the token.*

It matters: a retry that sends `fallback_credit_token` can't also set `fallbacks`. Have the helper omit `fallbacks` whenever it attaches the token.

The token belongs to fallback credit, a beta feature (`fallback-credit-2026-07-01`) for developers who write their own retry. The refusal returns the token in `stop_details`, and sending it on the retry to another model lowers the cost of caching the conversation again. If you don't need custom retry logic, server-side fallback or client-side fallback is the simpler route, because both apply the credit for you without any token handling in your code.